**Q: My understanding is that Claude's Riverside connector only trims existing footage and has nothing for adding music or stock media. Correct?**

No, the Riverside connector in the Claude marketplace lists audio and media tools beyond trimming. Stock content is covered by `editing_get_stock_media`, `editing_get_stock_music` and `editing_insert_stock_media`. The connector also has `editing_insert_audio` for inserting audio and `editing_insert_media_as_scene` for inserting media as a scene. A further audio tool is `editing_apply_smart_mutes`. Trimming exists as well, through `editing_cut_time_ranges`, but it is one tool among many that the connector for Riverside, the video and podcast creation platform, makes available to Claude.